The math reference of Anthropic's `k12-lesson-differentiation` skill tells Claude how to choose scaffolds, the supports that help below-level students think, within its cap of 1–2 embedded scaffolds per problem. The instruction reads: "Pick a primary scaffold first. Only add a second if it contributes a genuinely different mode. If the second does the same cognitive work as the primary, drop it." One scaffold is therefore the starting point, and a second has to meet that condition to stay.